GitHub issues are the channel for reporting bugs in Claude for Foundation Models, the Swift package that lets Apple's Foundation Models framework use Claude. Reports are welcome in the issue tracker at https://github.com/anthropics/ClaudeForFoundationModels. Code contributions are handled differently: external pull requests are not being accepted during the beta period, which the package is in now.